Connecting a Claude Managed Agents agent to an MCP (Model Context Protocol) server calls for three pieces of information, none optional. The server's Streamable HTTP endpoint goes in `url`. A unique label, which an `mcp_toolset` later cites as `mcp_server_name`, goes in `name`. The literal string `"url"` goes in `type`. Together they form one element of the agent's `mcp_servers` array:

```json
{
  "mcp_servers": [
    { "type": "url", "name": "linear", "url": "https://mcp.linear.app/mcp" }
  ]
}
```